`RIVET_REDIRECT_URI` is a `.env` key from the Rivet SDK reference in the partner-built Zoom plugin for Claude. It gives the redirect URI for the install/callback flow and is needed only for User OAuth. The value is found in the Zoom App Marketplace under OAuth settings -> Redirect URL. The plugin's example `.env` file fills it in with a placeholder development host and port 4002:

```env
RIVET_REDIRECT_URI="http://YOUR_DEV_HOST:4002"
```